Two rounds of tuning a Claude-powered cover-letter writer both look like good news. In the first, a small formatting tweak sent the score from the judge model soaring. In the second, the score rose a little, yet nobody on the team can say what the app now does differently.

Both gains deserve distrust in eval hill-climbing, where an app is changed and re-scored on a fixed eval round by round. The first is an implausible jump: when a model-graded score leaps further than the change could reasonably explain, the likeliest cause is that the judge was gamed. The team should spot-check outputs by hand before celebrating.

The second is an unexplained gain. With no identifiable behavior behind it, the increase is as likely to be noise or a measurement artifact as real progress, so it should not be reported as a win until someone can point to what moved it.